Claude for Manufacturing, an Anthropic plugin for Claude, works with four connectors once they are connected. Microsoft 365 supplies documents, mail and the folder where exports land. Oracle NetSuite and Infor M3 are the two options for ERP (enterprise resource planning) records, and a plant connects one of them. Autodesk Fusion covers CAD and CAM, meaning computer-aided design and computer-aided manufacturing.